**The AWS credentials that Claude Desktop on 3P gets are short-lived. If I'm in a long session, do I have to restart it when they run out?**

No, the app refreshes them mid-session. With in-app AWS sign-in for Amazon Bedrock, Claude Desktop on 3P checks the expiry of the AWS credentials before each turn. When they are close to expiring, it silently exchanges the IAM Identity Center token stored at sign-in for new AWS credentials, without prompting you. The stored token itself is a separate matter. If that token expires or is revoked, the app shows a **Sign in again** prompt, and clicking it reopens the AWS access portal in the browser.